# Claude Sonnet 4.6: Lifecycle and Core Specifications

Claude Sonnet 4.6 came out on February 17, 2026. Its status on Claude Platform is "Active (legacy)": developers can still call it, but it is no longer the current Sonnet model. That position belongs to Claude Sonnet 5.6, and Anthropic advises Claude Sonnet 4.6 users to consider migrating there. Retirement of Claude Sonnet 4.6 will come not sooner than February 17, 2027, one year after release. That date is an earliest bound and not an announced shutdown day.

**Input and output.** Claude Sonnet 4.6 takes text and images and produces text. Its context window is 1M tokens, and a synchronous Messages API call can return up to 128K output tokens.

**Thinking.** The model supports adaptive thinking, a mode in which Claude Sonnet 4.6 itself decides how much to think, with the effort parameter steering that decision. Earlier models offered extended thinking, a manual mode controlled through `budget_tokens`. On Claude Sonnet 4.6, extended thinking is deprecated.

**Knowledge dates.** Two cutoffs describe what Claude Sonnet 4.6 knows, and they are five months apart:

| Cutoff | Claude Sonnet 4.6 |
| :--- | :--- |
| Reliable knowledge cutoff | August 2025 |
| Training data cutoff | January 2026 |

The reliable knowledge cutoff is the date through which a model's knowledge is most extensive and dependable. A developer asking whether Claude Sonnet 4.6 can be trusted on an event from November 2025 should note that the event falls before the training data cutoff but after the reliable knowledge cutoff.